**Q: I've worked with plenty of REST APIs, so I assumed that archiving a thread in the Claude API's beta sessions API means sending DELETE to the thread's URL. Is that how it works?**

No. Archiving has its own endpoint, Archive Session Thread, and it uses POST on a path that ends in `/archive`:

```
POST /v1/sessions/{session_id}/threads/{thread_id}/archive
```

Fill in `{session_id}` with the session's ID and `{thread_id}` with the ID of the thread to archive. The thread's plain URL, `/v1/sessions/{session_id}/threads/{thread_id}`, is the path of Get Session Thread, which is a GET request. To archive, append `/archive` to that path and switch the method to POST.